Say a developer starts `/claude-api latency-optimize` to speed up a Claude app and is sent off to build an eval first. After the baseline run, no new command is suggested. The developer settles whether to commit the eval, that choice is carried out, and the latency work continues. The same return path applies when the starting point was `/claude-api hillclimb`, `/claude-api cost-optimize` or `/claude-api migrate`. The claude-api skill workflow that behaves this way when called from another is `/claude-api build-eval`.